**Moving between the two Google Cloud offerings with budgeted thinking**

*We're shifting from Google managed to Anthropic managed Claude Models on Google Cloud. Our requests set a thinking token budget on Claude Haiku 4.5 and Claude Sonnet 4.6. Does support for that change?*

It stays the same. Both offerings list identical support for extended thinking (`thinking.type: "enabled"` with `budget_tokens`) through the Messages API. Claude Opus 4.5 and Claude Haiku 4.5 are available, and Claude Opus 4.6 and Claude Sonnet 4.6 are deprecated. For your mix, Haiku 4.5 is available before and after the move, while Sonnet 4.6 is deprecated on both sides. Plan a migration for the deprecated requests regardless of who manages the service; adaptive thinking is the recommended alternative.